A QA analyst at a travel startup, Bashir, wants a side-by-side comparison of two versions of a booking agent: instructions, model and tools. He expected a history listing to hold only numbers and dates, and planned to ask developers for the rest.

The Claude API's List Agent Versions endpoint (beta, Managed Agents), `GET /v1/agents/{agent_id}/versions`, gives him more. In the example response, each item in the `data` array is a full agent object with `"type": "agent"` and an integer `version`, such as 1. Its other fields are:

- identity: `id`, `name`, `description`
- configuration: `model`, `system`, `tools`, `skills`, `mcp_servers`, `multiagent`, `execution_identity`
- `metadata`
- timestamps: `created_at`, `updated_at`, `archived_at`

In that example `multiagent` and `archived_at` are null, so Bashir's comparison script must tolerate nulls. He picks two items by `version` and compares `system`, `model` and `tools`.